A bakery's pre-order site needed a one-off change to how pickup slots are numbered. Claude Opus 4.6 delivered a reusable utility class and fallback paths for values that the site's own code never produces.

Overengineering of this kind is a tendency of Claude Opus 4.5 and Claude Opus 4.6. Two rules from Anthropic's sample prompt address it:

```text
- Defensive coding: Don't add error handling, fallbacks, or validation for scenarios
that can't happen. Trust internal code and framework guarantees. Only validate at system
boundaries (user input, external APIs).

- Abstractions: Don't create helpers, utilities, or abstractions for one-time
operations. Don't design for hypothetical future requirements. The right amount of
complexity is the minimum needed for the current task.
```

Validation keeps its place at system boundaries, which the rule identifies as user input and external APIs. For the bakery, the order form and any outside service response still get checked, while internal code is trusted and the one-time renumbering needs no utility class.